An accountant closing the books needs messages about an invoice from a particular stretch of time, and separately everything said about it on the day a payment went out. Results from other periods only get in the way.

The slack-search skill in the partner-built Slack plugin, kept in the GitHub repository anthropics/knowledge-work-plugins, lists four date filters for Slack:

```
before:YYYY-MM-DD   messages before a date
after:YYYY-MM-DD    messages after a date
on:YYYY-MM-DD       messages on a specific date
during:month        messages during a specific month
```

The first three take a date written as year, month and day. The last takes a month name, as in `during:january`. The accountant can bound the period with `after:` and `before:`, pick out the payment day with `on:`, or take a whole month with `during:`.